**Reading tau2-bench tokens and cost from file instead of the terminal**

When checking that thinking and effort settings took effect in tau2-bench, the numbers can come from the results file rather than the `Agent Performance Metrics` panel. Three lines get printed: the file path, the first simulation's assistant output tokens, and its `agent_cost`. The file chosen is whichever sorts last among `data/simulations/*/results.json`, and messages lacking usage count as zero through `(m.get('usage') or {})`. Anthropic's eval-audit-and-sweep skill, from the "Picking the Right Model" workshop, supplies the command:

```bash
python3 -c "import json,glob; p=sorted(glob.glob('data/simulations/*/results.json'))[-1]; d=json.load(open(p)); s=d['simulations'][0]; out=sum((m.get('usage') or {}).get('completion_tokens',0) for m in s['messages'] if m.get('role')=='assistant'); print('file:',p); print('output_tokens:',out); print('cost:',s['agent_cost'])"
```